How many identities should a model-hosting service register for a library-software company whose employees use Claude and whose ninety library customers use it too? The developer's guesses are one or ninety-one.

Claude Platform calls for two user profiles, and the service records which is which:

- **Internal use:** a profile that the onboarding steps set up for this use only. The employees' requests use it in a workspace with Enterprise Frontier Safeguards (EFS) on.
- **Their own customers:** the other profile, used in the workspace without EFS. All ninety libraries count together as one customer without EFS, so this profile stays unmarked.

The split exists because onboarding can give EFS only to the company's internal use. If Access Transparency is on for the non-EFS workspace or the organization, Anthropic can refuse the libraries' requests, so ask the Anthropic account team before sending them.